Priya maintains an internal assistant that talks to a dozen tool servers owned by different teams. Some teams upgrade quickly, others rarely, and she wants to know whether a schema change will force everyone to move on the same day.

The change in question is SEP-2106, a Final Standards Track proposal for the Model Context Protocol (MCP), created 2026-01-06. It loosens a tool's `inputSchema` (its arguments), `outputSchema` (its result shape) and `structuredContent` (the machine-readable result) to JSON Schema 2020-12. The proposal calls this wire-format backward compatible, with nuances that depend on the direction of the version mismatch. Priya should therefore check each pairing. A new client works with old servers, while a new server using the added freedom cannot assume an old client will accept its responses. The SEP is a historical record, and the current MCP specification holds the authoritative requirements.